**A seller in design conversations with product engineers**

Design conversations with Anthropic's product engineers came to include a person whose background was in sales and who helped shape new tools for the company's sales team. He held that seat as a GTM Architect, GTM being short for go-to-market. The person was Jared Sires, and his job had shifted together with the tooling he built. This account comes from "How one Anthropic seller rebuilt his team's workflows with Claude Code," published by Anthropic on June 5, 2026.